**What Claude Is Used For: An Overview**

Anthropic's Claude supports seven broad kinds of work: writing, learning something new, summarizing text, coding, debating or brainstorming, translating languages, and analyzing images. Three of these, writing, summarizing and brainstorming, deal directly with prose and ideas, and a single project often calls on all of them.

*Writing.* Claude drafts in many formats and styles. At the short end of the range are a text message and an email, and at the long end are a screenplay and a novel. A person who needs a two-line note to a colleague and a person working on a feature-length script can both ask Claude for help with the draft.

*Summarizing.* Where writing produces new text, summarizing shrinks text that already exists. Claude is great at turning long material into a concise summary. That material can be an article, a news story, a document or a conversation, and it can even be a book.

*Debating and brainstorming.* Claude can take the role of a partner in discussion. A person can bounce an idea off it, ask it to generate different viewpoints, request recommendations, or simply hold a conversation with it.

Consider a novelist whose book is set in a period she has been reading about. She can ask Claude to condense a long background article, then to offer several viewpoints on whether her protagonist should leave home in the first chapter, and finally to help draft that chapter. The three requests correspond to summarizing, brainstorming and writing.